Thirty-two is the number to compare against when a create request fails with a `400` and its `url` and event types look fine. Count what exists with `GET /v1/organizations/webhooks`; that list returns up to 20 endpoints by default, so set `limit` higher (up to 100) to see them all at once. A request that would take the total past 32 runs into the per-organization limit on Claude API organization webhook endpoints (beta).